Responding to a Safety Case can fail with a 403 error for a platform that offers Enterprise Frontier Safeguards (EFS) to its customers on Claude Platform. The thing to check is where the case gets reviewed. If the customer reviews that Safety Case from their own bucket, the platform doesn't need to respond and leaves the response to the customer.